Activating a profile, logging in again and still being authenticated as something else points to the shell environment. The Anthropic CLI (`ant`) lets two variables override its profiles, which are saved Claude API logins. On versions before 2.17.0 no profile escapes the override, and from 2.17.0 only one passed with `--profile` does. This is the CLI's top auth trap, and the variables to look for are a stale exported `ANTHROPIC_AUTH_TOKEN` or `ANTHROPIC_API_KEY`.